For a team newsletter tool, Ravi wants each line to read like "Sam asked for more budget; Jo decided." He planned two parsers for the two people involved, plus a separate lookup to turn IDs into names.

The example response of the Claude API's List Spend Limit Increase Requests endpoint, `GET /v1/organizations/spend_limit_increase_requests`, suggests less work. On a request, the `actor` object and the `resolved_by` object are shown with the same shape: a `type` of `"user_actor"` and the fields `deleted`, `email_address`, `name` and `user_id`, where `user_id` is a `user_...` ID.

```json
{
  "deleted": true,
  "email_address": "email_address",
  "name": "name",
  "type": "user_actor",
  "user_id": "user_01WxYzAbCdEfGhJkMnPqRsTu"
}
```

One function handles this shape in both places, reading `name` and `email_address` for display. The `user_...` form is also what the endpoint's `actor_ids[]` query parameter takes when Ravi filters by requester.